**I'm new to this API. My call for a service account's workspaces returned only about 20 results, though I expected more. Can I ask for a bigger batch?**

Yes, through the optional `limit` query parameter. On the Claude API's beta List Workspaces For Service Account endpoint (`GET /v1/organizations/service_accounts/{service_account_id}/workspaces`), `limit` is the number of results per page. It defaults to 20, which explains what you saw, and it accepts values from 1 to 100. Adding `?limit=100` to the URL requests the largest page allowed. If the account has more memberships than fit on one page, take the `next_page` cursor from the response and send it as the `page` query parameter to fetch the next batch.